**`server_tool_results.only.tools`**

The `only.tools` attribute belongs to the `anthropic_beta_agents` data source in the Anthropic Terraform provider. It sits in the web_fetch tool's `server_tool_results` block, the setting for which web_search and web_fetch results supply URLs that may be fetched, and it lists the tools whose results contribute. Its size ranges from 1 to 128 entries, each with a different name. An empty list is rejected, so allowing no tool's results is expressed with "none". The attribute is read-only.

```
items.tools.agent_toolset_20260401.configs.web_fetch.url_sources.server_tool_results.only.tools
```